**Prefilling a response with "{"**

Prefilling Claude's response means closing the `messages` list with a partial assistant message. The Claude Cookbook "JSON mode" recipe (March 3, 2024) ends that message with "{" so Claude skips its preamble and goes directly into the JSON. This works only on the legacy Claude Haiku 4.5; current Claude models return a 400. With the Anthropic Python SDK:

```python
client.messages.create(
    model="claude-haiku-4-5",
    max_tokens=1024,
    messages=[
        {
            "role": "user",
            "content": "Give me a JSON dict with names of famous athletes & their sports.",
        },
        {"role": "assistant", "content": "Here is the JSON requested:\n{"},
    ],
)
```